**Decision guide: should the pulse recommend more ad budget?**

The growth-pulse skill in Anthropic's small-business plugin produces a report called the pulse. Its thresholds file warns that one recommendation goes wrong more than any other: adding budget to a saturating channel. The file's default cutoffs can be read together when that question comes up.

**Is cost per lead rising while spend rises?** If both are climbing, the file says that the channel is saturating and that more budget will not fix it. Recommending more spend there is, by its account, the most common way the pulse gives bad advice. The cost-per-lead trend is green when flat or falling, yellow when rising 0% to 25%, and red when rising more than 25%.

**What does the spend return?** Return on ad spend, expressed as a multiple of the money spent, is green at 3x or better. It is yellow from 1.5x to 3x and red below 1.5x.

**Are leads holding up?** Lead volume against the prior period is yellow for a decline of 0% to 20% and red for a steeper one. Flat or growing volume is green.

**How is channel revenue moving?** There are two comparisons. Against the prior period, flat or growing is green, down 0% to 10% is yellow, and down more than 10% is red. Against the same period last year, green requires growth of 10% or more, yellow runs from down 5% to up 10%, and a fall of more than 5% is red.

These cutoffs are defaults, to be tuned to the owner's own targets.